**Q: I call `applyHostFonts` in my MCP App, but Claude's font never shows up in the widget. What am I missing?**

Check the content security policy (CSP) allowlist on your UI resource. `applyHostFonts` injects Claude's `@font-face` rules for Anthropic Sans, and the files are served from `https://assets.claude.ai`. They load only if that origin appears in `resourceDomains` under `_meta.ui.csp`. Add it to the resource contents you return from `registerAppResource`:

```ts
_meta: {
  ui: {
    csp: { resourceDomains: ["https://assets.claude.ai"] },
  },
},
```

Be selective when adding more entries. Origins listed in `resourceDomains` are also added to `script-src` and `style-src`, so the list should hold only origins you trust to serve executable code.